For a month, Kwame's on-call team received tidy pull requests whenever a new error appeared. One morning the fixes stop, and each session fails to authenticate with the error tracker, though nobody touched the configuration.

When `mcp_authentication_failed_error` appears after fixes that used to work, the Sentry autofix quickstart in anthropics/claude-quickstarts traces it to a failed OAuth refresh. Either the grant was revoked or the Sentry session behind it lapsed. This command shows which step fails:

```bash
ant beta:vaults:credentials mcp-oauth-validate
```

The repair is a fresh sign-in, which saves a new grant to the vault that webhook-started sessions use:

```bash
npm run sentry-login
```